`Mcp-Name` is a standard header in MCP's SEP-2243 (created 2026-02-04) that mirrors `params.name` or `params.uri` on `tools/call`, `resources/read` and `prompts/get` requests over Streamable HTTP. Leaving it out while the body holds a value is an error:

```json
"params": {"name": "foo"}
```

With that body and no `Mcp-Name`, the server MUST reject the request with HTTP 400 and the `HeaderMismatch` error code (`-32001` in the SEP, `-32020` in the current specification). An intermediary MAY reject it with a 400 status code.